**Lecture notes: reasoning about combined data-handling settings for Security posture attestations**

An attestation on the Security posture page in claude.ai states how an organization stands on a security control. Anthropic stores its fields and its comment, the written answer saved with it. An organization may have more than one data-handling setting, so ask three questions in order.

**1. Can a comment be saved at all?** Some settings block comments. A HIPAA-ready Enterprise plan is one example: fields are stored, comments usually cannot be saved, and any saved comment is stored. A blocking setting applies even when the organization also uses customer-managed encryption keys (CMEK) or zero data retention (ZDR) for Claude Code. When saving is blocked, the page shows no comment box and requests no answer. Comments saved before the block stay stored and are hidden.

**2. Which key protects what is stored?** CMEK encrypts the comment with the organization's key. The fields are stored but not encrypted with that key. The key might not take effect as soon as it is set up, and a comment saved before it takes effect stays under Anthropic's key.

**3. How long is it stored?** The setting makes no difference. Attestations are stored under CMEK, ZDR for Claude Code, and a HIPAA-ready Enterprise plan alike, and none shortens the storage of fields or a saved comment.

**Applying the order.** Take an organization with CMEK and a HIPAA-ready Enterprise plan whose settings block comments. Having its own key does not bring the comment box back, because question 1 is settled first. A new attestation stores fields only, outside the organization's key. Older comments remain stored, out of view.